Six sections describe each client matter in the AI Governance plugin of Anthropic's claude-for-legal repository: Parties, Matter type, Key facts, Matter-specific overrides, Related matters and Notes on confidentiality. Key facts is meant to run 2–5 sentences. Above those sections sit fields for the Slug, the Opened date, the Status and the Confidentiality level, which is standard, heightened or clean-team. At the very top is a work-product header that varies with the user's role and follows `## Outputs` in the plugin config. This layout is the `matter.md` template in the ai-governance-legal matter-workspace skill.